The spinner on a gym chain's internal release page has been turning since lunch. It stops only when the build that trainers receive from a Claude add-on equals the newest build, and that moment has not come.

The Claude Enterprise Plugins API gives no guarantee that `served_version_id` catches up with `latest_version_id`. A version waiting for its content scan might never be served, for example when the scan fails or an upload cancels the wait. Polling for the pointers to match is the wrong exit condition.

The page can show the waiting version's own scan result instead, read from `GET /v1/organizations/plugins/{plugin_id}/versions/{version}`. While scanning is on, that version is served only when its `content_scan` reads `completed` with `pass` or `warn`. After that, it is normally served without anyone choosing it.